**Terraform just created my new Anthropic workspace. How do I get credentials so a second config can put agents in it?**

There are two routes with the beta `anthropics/anthropic` provider. The first is a login through the `ant` CLI, under a new profile name and with the workspace's ID:

```sh
ant auth login --profile <new name> --workspace-id <id>
```

The second is a Workload Identity Federation rule (`anthropic_federation_rule`) that the first configuration, the one that made the workspace, creates for it. The rule alone isn't enough: that same configuration must also add the rule's service account to the workspace with `anthropic_workspace_service_account`.

Whichever you choose, set `workspace_id` in the second configuration's provider block so that the provider stops if the credential acts in a different workspace.